A logistics firm's backend developer, Priya, has been told to wire up two buttons in an internal tool: one that starts a new run of the company's agent and one that shows every run so far. She works with the beta Claude Managed Agents API for Amazon Bedrock and wants to know which addresses to call.

Both buttons use the same path and differ only in the HTTP method. In this API, such a run is a session. The Create Session operation is a POST, and the List Sessions operation is a GET:

```
POST /anthropic/v1/sessions
GET  /anthropic/v1/sessions
```

Priya connects the first button to the POST, which creates a session, and the second to the GET, which lists sessions.